Looking up contacts, adding or changing them, and checking chats on a WhatsApp Business account are tasks covered by six connector tools in Claude. Contact records are handled by `get_contacts`, `get_contact`, `create_contact` and `update_contact`, while `get_my_chats` retrieves chats and `get_unread_contacts` retrieves unread contacts. The connector that provides them is the one for LetsBot.